A ticket on the board of a car-wash chain's engineering team reads: "Let Claude look up open slots and answer customers." The backend is Go, and a teammate suggests Anthropic's kit for building agents because he has heard of it elsewhere.

That kit, the Agent SDK, is not yet available for Go, so the ticket cannot be planned around it in this language. The Claude API Go SDK supports two things: the Claude API itself, and tool use with `BetaToolRunner`, which is in beta. Tool use is the part that fits the slot lookup, while ordinary replies to customers go through `client.Messages.New`.

The team can stay in Go by installing the SDK:

```bash
go get github.com/anthropics/anthropic-sdk-go/v2
```

Its plan should record that the lookup feature depends on the beta `BetaToolRunner`.